**Anatomy of an `agent_toolset_20260401` entry**

`agent_toolset_20260401` is a toolset placed in an agent's `tools` list in Claude Managed Agents (beta). Its `default_config` object holds `enabled` and `permission_policy`, for example `{"type": "auto"}`. Its `configs` list holds one entry per tool, shaped `{"name": ..., "enabled": True}`. When `default_config` has `"enabled": False`, the `configs` list acts as an allowlist, so only the tools it enables are on. A Python SDK entry for a file-reading agent:

```python
tools=[{"type": "agent_toolset_20260401",
        "default_config": {"enabled": False, "permission_policy": {"type": "auto"}},
        "configs": [{"name": n, "enabled": True} for n in ("read", "glob", "grep")]}]
```